A veterinary clinic's scheduling agent checks calendars and books visits through the SDK tool runner. Before launch, the developer wants a backup model to answer whenever the main one declines, and plans to set it once on the client and move on.

The natural choice is client-side fallback, beta SDK middleware for the Messages API that sends a refused request to the next model in a list. In the Python SDK it is `BetaRefusalFallbackMiddleware`.

This agent hits a known pitfall. The middleware's retry fails on any request that continues a message thread, and the tool runner uses message threads by default. A test with one plain `client.beta.messages.create` call won't reveal the problem, since that call continues no thread. The developer should test refusals inside the tool runner flow itself and apply the message threads fix in the Client-side fallback reference before launch.